Technical specifications, research data or other substantial documentation about a device or drug can inform a whole protocol if they are handed over at Step 0, the initialization step of Anthropic's clinical-trial-protocol-skill in the anthropics/healthcare repository. The skill calls this "Rich Initial Context Support". The material is kept so that subsequent steps can refer back to it, and its location is the waypoint file `intervention_metadata.json`, under the field `initial_context`.